**Q: We're planning a roadmap for a busy Claude agent. What signals tell us it's time to adopt each tool context feature?**

For a high-volume agent on Claude Platform, a reasonable sequence ties each step to a trigger:

1. **From the start:** enable prompt caching on your tool definitions. Cache writes carry a 25 percent markup over base input pricing, which pays back on the second request that hits the cache.
2. **At 10 or more tools, or when baseline context usage becomes noticeable:** add tool search, which loads definitions on demand.
3. **When individual conversations run long enough that early results become irrelevant:** add context editing to trim old `tool_result` blocks.
4. **When you notice repetitive chains of small tool calls that could run as a single batch:** consider programmatic tool calling.